Claude Opus 5.6 (`claude-opus-5-6`) has a base price of $4 / MTok for input and $20 / MTok for output, where MTok means one million tokens. The Batch API cuts both rates by 50%. Batched requests to Claude Opus 5.6 therefore work out to $2 per million input tokens and $10 per million output tokens.